A repository's monthly spend limit for Claude Code's PR Steward, set in the repository's **Edit** dialog on the **Claude Ship** page, doesn't halt work at once. PR Steward pauses on each pull request only after a quiet period on that pull request, and until then it keeps working, including on new pushes and comments. In a self-hosted environment the result differs: PR Steward stops, and a person with write access has to start it again. Spend can pass the limit first in both cases.